**Claude for Teachers: an introduction**

Claude for Teachers is Anthropic's offering for educators who work in US K-12 schools and districts. Verified educators pay nothing for it through July 30, 2028. Eligible roles go beyond classroom teachers to include instructional coaches, specialists, interventionists, librarians, counselors and other certificated staff.

The offering starts from Claude Pro-level features, and Claude Code and Claude Cowork come with it. Four additions are aimed at teaching:

- **The Learning Commons connector.** It supplies Claude with academic standards for all 50 states, the prerequisite skills that sit beneath those standards, and curriculum context.
- **Teaching skills.** These are built for lesson planning and differentiation and are grounded in learning science.
- **Education connectors from partners.** MagicSchool, TeachFX and Canva for Education are among them.
- **FERPA-aligned protections.** FERPA is the US law on the privacy of student education records.

An educator can reach Claude for Teachers by either of two routes, and both are free through the same date. On the individual route, the educator verifies with a school email address and personally accepts the terms written for K-12. On the institutional route, an authorized administrator at the school or district sets up a free Claude Enterprise organization. Teachers then join it through district single sign-on, and the school or district accepts the K-12 terms a single time on behalf of everyone. That acceptance covers the data processing agreement (DPA) and, for public schools and districts, the Public Sector Addendum as well.